**Warning: `allowedEgressHosts` without a connection**

`allowedEgressHosts`, the Claude Desktop key for the hosts that shell commands in Code sessions can reach, should stay out of any profile or policy that doesn't set a connection. A connection is what the app uses to connect, such as an inference provider or bootstrap keys. When the key appears without one, the profile replaces the user's configuration, and Claude Desktop starts with nothing to connect to.